**Q: Our marketing lead says a brand should use one voice on social media and a different voice in proposals. Does the Brand Voice plugin for Claude Cowork work that way?**

No. In the enforcement model of Brand Voice, the Tribe AI plugin for Claude Cowork, voice is WHO the brand is: its personality, values and identity. The plugin suggests thinking of voice as the brand's character, and holds that it never changes regardless of channel, audience or content type. A social post and a proposal from the same company therefore share one voice. The thing that differs between them is what the plugin calls tone, meaning the formality, energy and technical depth of a given piece.